When a QA team needs to know what a feature branch changes, the Quality Supervisor plugin for Qase can analyze the branch and write up the impact for a QA audience. A regression/new checklist comes with that analysis, and the output draws on the cases that already exist in the Qase project. The Claude marketplace listing names this component `analyzing-change-impact`.